Comparing Claude models by price per million tokens alone misses how many tokens the text turns into. A document measuring 100,000 tokens on Claude Sonnet 4.6 or an earlier model would measure around 130,000 on Claude 4.7 and later models or on Claude Mythos Preview, though content and workload shape move the exact figure. The cause is the newer tokenizer in those models, which produces approximately 30% more tokens than the previous tokenizer and contributes to their improved performance across many tasks.